Amateur astronomers on two continents use a stargazing planner to decide how warmly to dress. Its weather function can't run without a place, accepts exactly two spellings for the temperature scale, and works fine when no scale is given. The developer has explained all of this in a prompt paragraph.

These rules belong in the tool's `input_schema`, the JSON Schema object in a Claude API tool definition. `properties` lists each parameter with a `type` and a `description`, `enum` limits the allowed values, and `required` names the mandatory parameters. For `get_weather`:

```json
{
  "type": "object",
  "properties": {
    "location": {
      "type": "string",
      "description": "The city and state, e.g. San Francisco, CA"
    },
    "unit": {
      "type": "string",
      "enum": ["celsius", "fahrenheit"],
      "description": "The unit of temperature, either 'celsius' or 'fahrenheit'"
    }
  },
  "required": ["location"]
}
```

Only `location` appears in `required`, which leaves `unit` optional. Adding `"strict": true` to the tool definition makes each completed call match this schema.